Crossword fans chat with a hint bot that runs on Claude Opus 5 and replies with no reasoning step. The product owner sketches a new behavior: stay light for easy clues, then make Claude work much harder once a solver has been stuck for five messages in the same chat.

Two limits on the Messages API stand in the way. Several Claude models turn off thinking only at `high` effort or lower, and on those models effort can't change partway through a conversation. Claude Opus 5 has the `high`-or-lower limit with `"disabled"`, as does Claude Haiku 5.5, and Claude Sonnet 5.5 has it with `"between_tools"`. "Thinking types by model", on the Thinking configuration page, names the affected models.

The developer therefore picks one effort level, no higher than `high`, when a chat begins and keeps it. Effort still matters with thinking off, since it applies to the text and tool calls.